**Q: A teammate told me commas never work in Claude Code hook matchers. But `"Edit,Write"` fires fine on my laptop and does nothing on his. Who's right?**

You are each describing your own version. From Claude Code v2.1.191 onward, a `,` in a hook's `matcher` (the string of tool names that trigger the hook) is a list separator, equivalent to `|`. Versions before v2.1.191 evaluate the comma as a literal character, so `"Edit,Write"` matches no tool and the hook never fires. That fits what your teammate sees if his version is older.

He can upgrade Claude Code, or you can switch the separator to a pipe, which works on versions both before and after v2.1.191:

```json
"matcher": "Edit|Write"
```